Seeing `approved` on a Connector Request does not prove that the directory connector is currently enabled for the Claude Enterprise organization. The value records the latest decision on members' requests, from either the beta Connectors API or claude.ai, as `denied` also does. As long as one member is still waiting, the value is `pending` instead. All three belong to the field named `status`.